Having joined a museum's digital team from an API-first startup, an engineer brings along a favorite admin script. It enumerates workspaces, API keys and rate limits, then checks which network addresses are allowed in. The museum uses Claude Enterprise (claude.ai) only, and she wants to know which parts are worth keeping.

Most of the script belongs to the other organization type. The Admin API endpoints for workspaces, API keys and rate limits are available to Claude Console (Claude Platform) organizations and are not available to Claude Enterprise organizations, so those three steps should go. The address check maps to the IP allowlist endpoints, which both Claude Console and Claude Enterprise organizations can use, in beta. That step can stay, once the script authenticates with the museum's Enterprise Admin API key, since the two organization types use different keys.